Two subsidiaries of a logistics group both run Claude on Google Cloud for a fuel price monitor. One team sifts lookup results with code to save tokens; the other is told it cannot. Both insist they use the same cloud.

The difference is who manages the deployment. Claude's web search tool is stable on both Google Cloud offerings, but they differ in dynamic filtering, the feature in which Claude writes and runs code to drop irrelevant results before they reach the context window.

- Claude Models on Google Cloud (Anthropic managed) support dynamic filtering. It takes `web_search_20260209` or later and a Claude 4.6 or later model.
- Claude Models on Google Cloud (Google managed) offer only the basic tool, `web_search_20250305`, without dynamic filtering.

The team on the Google managed offering should use the basic tool entry and expect every search result to load into context:

```json
{"type": "web_search_20250305", "name": "web_search"}
```